November 17, 2026 is the date on which Anthropic announced a new way for customers of third-party platforms to pay for their Claude API usage without handing over an API key. The feature launched as a beta, available on the Claude Platform the same day, and its name is linked billing.